**Q: What should session IDs look like in the Compliance API, and which status do I get if my CSV import mangles one?**

The prefix depends on where the session runs. Local sessions, on users' machines, use `clls_` identifiers. Remote sessions, in the cloud, use `cse_` identifiers.

An ID that isn't a well-formed identifier of the right kind gets 400 Bad Request, not 404. The 404 messages `Local session not found.` and `Remote session not found.` are for IDs that don't match a session or transcript your key can read.

So if a batch from your import returns 400s, inspect the ID strings, fix the request, and then resend it. Retrying the same malformed ID won't help.